**Expiration dates on Claude API keys**

An API key is a credential, and anyone who obtains a copy of it can use it for as long as it stays valid. The Claude Console lets users with API accounts shorten that period by giving a key an end date, also called its expiration. Anthropic gives the reason for the feature as limiting the damage if a key leaks. The option covers both ordinary API keys and Admin API keys.

The expiration is chosen when the key is created in the Claude Console. Three kinds of choice are offered. The first is a preset, which is one of four fixed lengths: 3 hours, 1 day, 7 days, or 30 days. The second is a custom duration, for a lifetime that none of the presets match. The third is Never, which creates a key with no end date.

Keys that existed before expiration dates were introduced were not changed by the feature. An organization can therefore hold older keys alongside newer ones that were given an end date at creation. To find out when a given key expires without opening the Console, read the `expires_at` field in the Admin API.